A test in Kwame's Model Context Protocol (MCP) client fails intermittently. It answers a paused translation job's question, receives a success reply, checks the job immediately and sometimes finds it still waiting for input. He suspects that the server lost his answer.

Under the MCP Tasks Extension (SEP-2663, created 2026-04-27, Final), this behavior is permitted. A server MUST acknowledge a successful `tasks/update`, the method that delivers `inputResponses` to a task, with an empty result:

```typescript
type UpdateTaskResult = Result; // empty acknowledgement
```

The acknowledgement is eventually consistent: the server MAY accept the responses and return it before the status seen through `tasks/get` or `notifications/tasks` reflects them. Kwame changes the test to keep polling after the acknowledgement, and his client tracks answered `inputRequests` keys so it does not respond twice. SEP-2663 records the design as accepted; the current MCP specification is authoritative.